**Half-finished work after turning everything down**

To save money, a freelance developer named Ines turned Claude Code to its most frugal setting and left it there. Then she asked it to migrate a client's booking form across a dozen files. It came back after changing four. She spent time reading diffs to learn where it had stopped, prompted again, and got another partial result.

This pattern points to an effort level that is too low. Effort tells the model how many resources to spend on a task, and when the allowance is too small, the model will likely stop early and return unfinished work. The early stop signals that the request was more complex than the effort allowed for. Locating the stopping point and re-prompting can cost more than a correct setting would have.

Ines can run `/effort auto` to return to the model's default, then go up one level if the work still comes back incomplete.